**Troubleshooting custom tools in Claude Managed Agents**

Custom tools are executed by your application. Some of the symptoms below concern their names, and others concern the session tool runner, the helper in the Python, TypeScript and Go SDKs that runs the calls for you.

**A 400 error when declaring a custom tool.** Check the name. The prefixes `mcp__` and `ant__` are off limits, and so is any name equal to a built-in agent tool's, such as `bash`, `read` or `web_search`. Rename the tool to something like `get_weather`.

**An existing agent rejects updates, or new sessions fail with 400.** The agent may already store a custom tool whose name begins with `ant__`. Such an agent accepts only one kind of update: one that sends `tools` with that tool left out. A new session that would run with the tool is refused with a 400. Send the cleaned-up `tools` array, remembering that an update replaces `tools`, so each remaining custom tool needs its `permission_policy` sent again or it resets to the default.

**Calls queue up behind each other.** This is the runner's normal behaviour, since it executes one call at a time. In sessions with subagents or async tools, increase `max_concurrent_calls`, provided your tools can overlap.

**A side effect happened twice after a restart.** A tool that was mid-run when the process died gets executed again by the runner. The fix lies in the tool: write it so that repeating a call does no harm.